# Troubleshooting: the agent can still use `gh` although only GitHub MCP tools are allowed

**Applies to:** Claude Agent SDK for Python, with the GitHub MCP (Model Context Protocol) server configured under the key `github`.

**Symptom.** You set `allowed_tools=["mcp__github"]` in `ClaudeAgentOptions` and expected the agent to be confined to GitHub MCP tools. Bash is still available to it, which means it could run the `gh` command-line tool and bypass MCP.

**Cause.** As the Claude Cookbook observability agent notebook (September 12, 2025) explains, `allowed_tools` governs permission prompting only. It does not decide which tools exist for the agent. Taking a tool away requires `disallowed_tools`.

**Fix.** Keep the allow entry and add the four tools that the notebook blocks. Here `github_mcp` is the dict that defines the GitHub server:

```python
ClaudeSDKClient(
    options=ClaudeAgentOptions(
        model="claude-opus-5-5",
        mcp_servers=github_mcp,
        allowed_tools=["mcp__github"],
        disallowed_tools=["Bash", "Agent", "WebSearch", "WebFetch"],
        permission_mode="acceptEdits",
        setting_sources=[],
    )
)
```

`Agent` is the subagent tool. Before claude-agent-sdk 0.2 it was named `Task`.

**Check the result.** Look at the names of the tools the agent calls. Tools from a server registered as `github` start with `mcp__github__`, for example:

- `mcp__github__search_repositories` and `mcp__github__search_issues`
- `mcp__github__list_commits` and `mcp__github__get_commit`
- `mcp__github__list_pull_requests` and `mcp__github__pull_request_read`
- `mcp__github__get_file_contents`

The shorter form `mcp__github`, with no tool name after it, is how the notebook refers to the server itself in `allowed_tools`. With the options above, every tool call in the notebook's recorded GitHub runs on `claude-opus-5-5` carried the `mcp__github__` prefix.